A product marketer for a task tracking tool notices that many lost prospects never bought from a rival. Some kept their spreadsheets, and others changed nothing at all. She wonders whether these cases belong in an analysis of the competition.

The competitive-brief skill in Anthropic's product-management plugin (anthropics/knowledge-work-plugins) counts them as indirect competitors, one of four levels in its competitive set. Indirect competitors solve the same problem as the product but take a different approach to the same user need. The skill's example is spreadsheets versus a dedicated project management tool, which matches her first group.

The category also includes "non-consumption", the skill's term for cases where the competitor is doing nothing or using a manual process. Her prospects who changed nothing fall there. Direct competitors differ in that they solve the same problem for the same users in the same way.